A permissions matrix drafted for a Claude-based landscaping-quote tool has separate rows for two session labels, on the guess that the "cases" label touches only cases and the "responses" label only responses. The two rows should be identical.

In the Enterprise Frontier Safeguards (EFS) review role for a customer-held Amazon S3 bucket, `anthropic-efs-${RoleDigest}-review`, the source identities `anthropic-efs-review-cases` and `anthropic-efs-review-responses` hold the same grants. Each can write, read and list review cases, read and list the customer's responses, and write summaries and notices. Neither can delete.

The match follows from how the policy is written. Its S3 write, read and list statements for this work never name the two identities. They shut out the third one instead:

```yaml
StringNotEquals:
  aws:SourceIdentity: anthropic-efs-review-removal
```

The labels still differ in CloudTrail, which records the source identity that names each session's job.